**The built-in browser in Claude Desktop on 3P**

The built-in browser adds a **Browser** pane to tasks and Code sessions in Claude Desktop on third-party (3P) when it is on; it is off by default. Users can open and sign in to any site in the pane. Claude can use it to open pages, read them, click, type, fill in forms, take screenshots, and run JavaScript on a page. Claude can't use the pane in an SSH remote session or in a Code session in Windows Subsystem for Linux (WSL).